**Q: I've got my key in an environment variable and a JSON body ready for a workspace role change. How do I pass the key, and what content type should I declare?**

For the Claude API's Update Workspace Member endpoint, a beta organization endpoint that changes a User's role in a Workspace, Anthropic's example request passes the key as a bearer token in the `Authorization` header and declares the body as JSON:

```bash
-H 'Content-Type: application/json' \
-H "Authorization: Bearer $ANTHROPIC_API_KEY"
```

The `Authorization` line uses double quotes so that the shell substitutes the value of `$ANTHROPIC_API_KEY`. The JSON body, for example `{"workspace_role": "workspace_admin"}`, is sent by POST to `https://api.anthropic.com/v1/organizations/workspaces/{workspace_id}/members/{user_id}`.